Northeastern University, the London School of Economics and Political Science, and Champlain College were the three institutions given campus-wide access at the launch of Anthropic's Claude version for higher education. The same launch brought Learning mode and new programs for students. The product introduced with these elements is named Claude for Education.